A museum's digital producer has a spec for an audio-guide feature that now runs to many pages, packed with clever suggestions from curators. She does not want to dismiss them, but she doubts they all belong. The write-spec skill in Anthropic's product-management plugin offers two techniques for keeping a project from swelling past its purpose. One is to review the spec against the original problem statement and ask, "does everything serve it?" In the skill's PRD format, the problem statement is 2-3 sentences naming the user problem, who is affected and the impact of not solving it. The other is to create a "parking lot" for good ideas that are not in scope. She would reread each item against the problem statement, keep those that serve it, and move the remaining curator ideas to the parking lot.